A developer building a language-tutoring app has written a nightly job that shortens long student chats. It calls a model with a homemade "condense this lesson" prompt and stores the result. The job is one more thing to maintain, and she would like to delete it.

Compaction on the Claude API can take over that work. Compaction replaces the older turns of a conversation with a summary, and Claude writes that summary on the server, so the tutoring app needs no summarization code of its own.

Two kinds exist, both in beta. Compaction on demand produces the summary when the app sends a request for it, and compaction at a token threshold produces it when input tokens reach a trigger that the developer sets. With on-demand compaction, which she should use wherever it is available, her remaining code is a loop that requests the summary and swaps it in.